`rect` is the bounding-box property in the JSON that `extract_form_field_info.py` writes, in the pdf skill of the research-agent demo (anthropics/claude-agent-sdk-demos). Its four numbers are ordered [left, bottom, right, top] and are given in PDF coordinates, in which y=0 is the bottom of the page. The skill's FORMS.md reminds Claude to convert these PDF coordinates to image coordinates when it analyzes the PNG page images to work out what each form field is for.